The developer of a travel-itinerary builder multiplies token counts by hand to estimate spending, and the estimate ignores the web lookups and code runs that Claude performs. A Claude Console organization can read these costs directly from `/v1/organizations/cost_report`, the Cost API within the legacy Usage and Cost API. It returns service-level cost breakdowns in USD for three cost types: token usage, web search and code execution. Priority Tier costs are the exception and are not included.

One limit shapes the design. The developer also hoped for an hour-by-hour spending curve, but the only time granularity of this endpoint is daily (`1d`). Finer intervals of `1h` and `1m` exist on the usage endpoint, `/v1/organizations/usage_report/messages`, which measures tokens. New integrations are directed to the Usage and Cost Analytics API, which is in beta.